**Q: Anthropic approved our hosts for file transfers a while ago, so I thought we were done with that. Now Claude Code shows "has not approved this connector's current address". What happened?**

An earlier approval doesn't carry over to a new address. That message in a file transfer result means that a server URL on your Connectors Directory listing was added or changed after Anthropic approved your hosts. Request host approval again.

Check your listing for a recent edit, such as a new URL for your MCP server or a change to an existing one. Testing uploads and downloads with Claude needs a published listing with approved hosts, and the address that people connect to must exactly match an address on that listing.